Before letting a developer experiment with an AI assistant, the operations head of an online store asks a blunt question: could it buy something, bill a customer, or edit a product page that shoppers are looking at right now?

For the `anthropics/commerce-agents` repository the answer is no. Nothing in it places an order, charges a card or changes a live listing. On the shopping side, `checkout` renders the cart and leaves completing the purchase to the host, meaning the application that embeds the agent. On the merchant side, every write is staged, held as a pending change until a person approves it.

She should also know what remains hers. Business rules, authorization and compliance are the responsibility of the deployment, so her team has to supply them when it connects the agents to real systems.